No output tokens reported, and a refreshed cache on every answered request: Anthropic saw both results on August 26, 2026, while keeping a 5-minute prompt cache warm on Claude Fable 5.1. The requests involved were keep-alives, repeats of the unchanged prefix during a pause. Three days before, the test had allowed them one token with `max_tokens: 1`. The August 26 results came from sending them with `max_tokens: 0`.